**A filter that finds fewer files than it should**

An energy company's search tool lets staff filter claude.ai uploads by typing a classification as it appears in their Microsoft admin console. The tool compares that text with the name returned for each file, and some files with the right label never match.

The Compliance API returns Microsoft Purview sensitivity labels in beta for Claude Enterprise organizations. Its `label_name` is the name stored in the file, and it can differ from the label's display name in Microsoft Purview. It can also be missing.

Match on `label_id`, the label's GUID, which every entry in `labels` has. List your labels in Microsoft Purview to map each `label_id` to its display name, then use that map. In Python:

```python
# display_names: label_id -> display name, from Microsoft Purview
shown = display_names.get(label["label_id"], label["label_id"])
```